During a reorganization, an engineering manager moved about 250 GitHub repositories into one team's Claude Code access policy. His summary script reports only 100 additions, and he worries the rest failed.

The script reads the Compliance API feed (`GET /v1/compliance/activities`), where edits to a Claude Code agent proxy profile, the bundle that holds this policy, appear as `ccr_agent_proxy_profile_updated`. Each `github_access_changes` entry has these fields:

- `repos_added`: repositories (owner/name) the profile can now read and write to.
- `repos_removed`: repositories it can no longer write to.
- `repo_count`: the total it can read and write to after the change.
- `repos_truncated`: whether either list was capped.

Each list holds at most 100 entries. With `repos_truncated` true, some changed repositories were left out of the record. He should check `repo_count` for the post-change total instead of counting the names.